Claude Code with zero data retention (ZDR) is an Eligible Service under Anthropic's Business Associate Agreement (BAA), whether it is accessed through Claude Enterprise or through a first-party (1P) API organization. On Claude Enterprise, ZDR is available for qualified accounts only. In either setup, Claude Code can't use Covered Models, such as Claude Fable 5, which require 30-day data retention, unless Anthropic has expressly authorized that for the organization.